**Q: I have no browser infrastructure. If I enable Claude's browser use tool, I get a hosted Chrome-style environment from Anthropic, correct?**

No, you supply the browser. The browser use tool, identified as `browser_toolset_20260801`, launched on August 19, 2026 as a client toolset: it drives a browser that your own application hosts. Plan for running that browser yourself.

Its scope was the browser viewport, the area where the page is displayed, and it did not extend to a whole desktop. Computer use was offered as a separate toolset, `computer_toolset_20260801`.

At launch on the Claude API, the browser toolset was available for Claude Fable 5, Claude Mythos 5, Claude Opus 5, Claude Sonnet 5, and Claude Opus 4.8.